**Q: Half our Claude Opus traffic is simple stuff that doesn't need exhaustive answers. Other than begging for brevity in the prompt, can I rein in token spend?**

Look at the effort parameter on the Claude API. It lets you control token usage by trading off response thoroughness against efficiency, so routine requests can lean toward efficiency while hard ones keep their thoroughness. Effort first appeared on November 24, 2025 as a beta for Claude Opus 4.5. On February 5, 2026, two things changed: the beta header was no longer required, and Claude Opus 4.6 gained support. That release also made effort the replacement for `budget_tokens` in controlling thinking depth on new models, so on those models it is your thinking-depth control as well.